SigV4 signing through the AWS default credential chain is not the only way for the Anthropic CLI (`ant` 1.42.0 or later) to authenticate to Claude Platform on AWS. A key generated in the AWS Console works as well, and supplying one is itself enough to make `ant` select AWS. There are two ways to hand it over: pipe it to `--aws-api-key-stdin`, or set the variable `ANTHROPIC_AWS_API_KEY`.